# Design note: central controls for an AI-native development lifecycle

**Context.** The Claude Academy AI-native SDLC playbook describes a software development lifecycle (SDLC) transformed by more advanced models and harnesses. In that description, people's judgment remains at the center of the process, and the governance and regulation requirements of large enterprises are taken into consideration. This note covers three of the controls that a platform team sets up for such a lifecycle.

**Configuration: settings precedence and managed-only keys.** Claude Code settings are ranked by an order of precedence. Certain keys are also designated managed-only. A configuration design has to account for both properties, and settings come early in the playbook's rough rollout order, immediately after organization setup.

**Tools: managed MCP.** The tool surface is the set of tools available to the Claude Code agent. Managed MCP, which builds on the open MCP standard, lets an organization control that surface from a central place. It is the control to reach for when tool decisions belong to the organization.

**Records: the Compliance API.** Three capabilities come with the Compliance API: an Enterprise activity feed, chat retrieval and chat deletion. It appears near the end of the rollout order, after monitoring and before the security model.

**Summary of responsibilities.** Settings govern how Claude Code is configured, managed MCP governs the agent's tools, and the Compliance API covers Enterprise activity and chats.